Mei is hosting Agent Battle, the Minecraft workshop on Claude Managed Agents in anthropics/cwc-workshops, on a public address. She would like only her attendees' bots to be able to submit scores.

The event server's `WORKSHOP_KEY` environment variable handles this. It is the shared secret that participants' bots use to POST scores and to register with the relay, the part of the server that connects cloud agents to bots. Setting it is recommended rather than required, and leaving it unset makes access open.

She generates a value when configuring the server:

```bash
WORKSHOP_KEY=$(openssl rand -hex 16)
```

She saves that value, because participants need it under a different name. It goes into the repository's `.env.event` file as `LEADERBOARD_KEY`. The server's `WORKSHOP_KEY` and the participants' `LEADERBOARD_KEY` hold the same secret.